**Tool runner compared with a hand-written Claude agentic loop**

The tool runner, called in the Anthropic Python SDK through the beta method `client.beta.messages.tool_runner()`, automates the cycle of API calls and tool executions. In a calendar-agent example with `claude-opus-5-6` and two tools, `create_calendar_event` and `list_calendar_events`, its output is identical to that of a hand-written multi-tool loop. What changes is the code. The runner version has roughly half the lines, contains no manual loop, and keeps each tool's schema next to its implementation.